**Q:** I use Design and Slides in Claude Desktop on third-party (3P). If I click **Allow for this task** when Claude asks to save or upload something to my deck, does that include files from folders I connected?

**A:** It depends on the version. From 20.10192.0, the choice for saves covers files in folders you connected to the task, provided Claude can read the file in that task without asking. From 20.12914.0, the choice for uploads covers those folders too, and both choices cover files you attached to the task.

Claude still asks about a connected-folder file named like a file of passwords or keys, about attached files with some such names (`.env`, for example), and while a hook could run when Claude reads a file.